**Is `n_compactions * TRIGGER_THRESHOLD` the true number of tokens my Claude agent has used?**

No, it's an estimate. The formula belongs to a budgeting pattern for threshold compaction on the Claude Messages API (beta `compact-2026-01-12`). The client counts how many times the conversation was summarized, multiplies by the input-token trigger, and compares the result with a total budget of its own choosing. In Python, with example values of 100,000 tokens for the trigger and 3,000,000 for the budget:

```python
TRIGGER_THRESHOLD = 100_000
TOTAL_TOKEN_BUDGET = 3_000_000

over_budget = n_compactions * TRIGGER_THRESHOLD >= TOTAL_TOKEN_BUDGET
```

Those numbers make the test pass at the 30th compaction. Use the figure to decide when to conclude the task, and don't report it as an exact count. Any trigger you choose must be at least 50,000 tokens.